**I added `"allowAllClaudeAiMcps": true` to my project settings and my claude.ai connectors are still gone. Typo?**

The spelling is right, but the location isn't one that counts. Claude Code ignores `allowAllClaudeAiMcps` in project settings and in user settings. It reads the key only from policy tiers an administrator controls:

- server-managed settings
- an MDM-deployed plist or an HKLM registry key
- a system `managed-settings.json` file

The setting restores claude.ai connectors that were suppressed when your organization deployed `managed-mcp.json`, the file that takes exclusive control of MCP servers. Because only admin tiers are read, users can't switch those connectors back on themselves. Ask your administrator to set it in one of the places above.